TextToQuant is a Claude marketplace plugin that lets users run and rerun backtests of trading strategies from Claude across three markets: crypto, forex and equities. After a run, the user can see the full report. It contains a price chart with trade markers, equity and drawdown, a trade ledger, Monte Carlo and a metrics board.